**Q: We point Claude Code at a Bedrock base URL on a non-default port. Is the port part of the signed Host header?**

It is from version 2.1.285. On September 29, 2026, Claude Code 2.1.285 changed requests sent to a base URL with a non-default port so that the port is included in the SigV4-signed Host header. The change covered three providers: Bedrock, Mantle and Claude Platform on AWS.

The condition is the non-default port in the base URL, which your setup has. To find out whether your installation includes this signing behavior, check that it is 2.1.285 or later:

```
claude --version
```